Can a member with `developer` or `billing` manage other users in a Claude Console organization? No. The first manages API keys and the second manages billing, each alongside Playground access, and neither reaches user management. The `user` and `claude_code_user` roles don't either. Only one Console organization role can manage users, and it also includes Playground, Claude Code, API key management and billing management. That role is `admin`.